A platform administrator is willing to let an agent double-check reported C bugs in a repository, but he does not want it running shell commands. The triage step of the Claude Cookbook vulnerability detection agent (Claude Agent SDK for Python, April 22, 2026) is configured this way:

```python
triage_options = ClaudeAgentOptions(
    model=MODEL_NAME,
    cwd=str(TARGET_DIR),
    system_prompt={"type": "preset", "preset": "claude_code", "append": ENGAGEMENT_CONTEXT},
    allowed_tools=["Read", "Grep"],
    disallowed_tools=["Bash"],
)
```

`MODEL_NAME` is `"claude-opus-4-7"`, and `cwd` points the agent at the directory under review. The `claude_code` preset keeps Claude Code's default system prompt and appends `ENGAGEMENT_CONTEXT`, a block recording that the work is authorized by the code owner, runs in an isolated read-only sandbox, and feeds responsible disclosure. Those three claims must stay true for any real target. Claude Code's built-in `Read` and `Grep` tools let triage re-read the target code, while `Bash` is disallowed.